**We keep everything in Confluence and JIRA behind our firewall. I figured Claude could only see them if we published some endpoint to the internet. Is that right?**

No, you don't have to publish anything. Claude Desktop supports desktop extensions, which are installable packages that run Model Context Protocol (MCP) servers locally on a user's machine. A desktop extension can connect to internal wikis, JIRA, Confluence and other systems that sit behind your company's firewall.

Because the extension operates within your corporate network boundaries, it reaches those internal resources without exposing them on public infrastructure. Your Confluence and JIRA stay where they are, and Claude Desktop gets to them through the MCP server running on the employee's own computer.